**Pixel coordinates versus normalized coordinates in Claude prompts**

Pixel coordinates give a position as an absolute count of pixels, while normalized coordinates express it on a fixed scale such as 0 to 1000. Claude works best with the first kind and does not work well when asked for the second. The request for pixels should be explicit, as in this prompt:

```text
Return the bounding box of each table as [x1, y1, x2, y2] (top-left and bottom-right corners) in pixel coordinates.
```

Any normalization that an application needs belongs in its own code, applied to the pixel values afterward.